**Spotting a move away from legacy "all" repository access**

Policies made before per-repository grants became required may still show GitHub access as "all", a legacy value that can no longer be assigned. The other two modes for a Claude Code agent proxy profile (a reusable access-policy bundle) are "list", an explicit set of repositories, and "none", no access. In the Claude Compliance API (`GET /v1/compliance/activities`), the `github_access_changes` entries of `ccr_agent_proxy_profile_updated` report the resulting mode in `access_mode`. The former mode is in `previous_access_mode`, which is left out unless the mode actually switched. A switch looks like this excerpt:

```json
{
  "access_mode": "list",
  "previous_access_mode": "all"
}
```